**Can anything spot rules in my prompt that disagree with each other?**

*Five people have edited our support prompt, and I suspect some lines now cancel out. Does Claude Code's audit notice that kind of thing?*

It did in Anthropic's example. Run on a support-desk prompt targeting Claude Opus 5, `/claude-api prompt-audit` (a command of the Claude API skill that ships with Claude Code) flagged two live contradictions. Line 15 said to confirm before every refund, while line 17 said to process every eligible refund immediately. Line 19 demanded a complete recap and also a three-sentence maximum.

Conflicts like these are worth resolving: in Anthropic's support-desk evaluation, removing contradictory rules restored accuracy on Claude Opus 5.